Searching for a launch date, a marketing writer gets only informal material: a message from the middle of a chat thread, the thread's closing message, a draft plan and a comment on a task. None is an official page, and she would like to know how they compare.

They occupy the lower part of the authority scale in the knowledge-synthesis skill, which belongs to Anthropic's enterprise-search plugin. The scale ranks source types to help Claude assess confidence. Chat messages that conclude a thread are moderate, being informal but real-time. Mid-thread chat messages are lower, because they may not reflect the final position. Draft documents are low, because they are not finalized. Task comments are contextual, and their authority depends on the commenter.

So the closing message outranks the mid-thread one, the draft plan rates low, and the task comment's weight depends on who wrote it.